A request for very recent connector usage can fail with an error that states the latest day for which data exists, and numbers fetched for a day may shift by a few percent when fetched again in the following days. Both behaviors belong to the Claude API's Get Connector Usage endpoint, `GET /v1/organizations/analytics/connectors`, whose data typically trails by 1 day (the delay depends on the query). Claude Enterprise organizations call it with a `read:analytics` API key.